**Decision guide: what follows a triage result**

The use-case-triage skill in the ai-governance-legal plugin (Anthropic's claude-for-legal repository) checks an AI use case against the company's use case registry, its record of decided positions. Once a classification exists, these questions determine the follow-up.

**Was the use case already deployed, and does an older registry entry cover it?**
A triage of something already running is called retroactive triage. The skill says such triages often surface a superseded entry whose conditions have drifted from what the company now does. In that case the usual right move is to update the existing entry and not to create another row.

**Did a retroactive triage come out conditional?**
Then the conditions should be confirmed in place now. The skill says they are not to be assumed.

**Is the classification absent from the registry?**
Claude proposes a table row with four columns: the use case description, a status of Approved, Conditional or Never, any conditions, and the reason if the status is Never.

```
| [Use case description] | [Approved/Conditional/Never] | [Conditions if any] | [Reason if Never] |
```

The row belongs under "Use case registry" in `~/.claude/plugins/config/claude-for-legal/ai-governance-legal/CLAUDE.md`.

**Who chooses the next action?**
The lawyer does. Claude is told to end with the next-steps decision tree defined under `## Outputs` in CLAUDE.md. That tree has five default branches:

- draft the X
- escalate
- get more facts
- watch and wait
- something else

The skill calls these "a starting point, not a lock-in" and directs Claude to customize the options to what the triage just produced. Its summary of the division of labor is: "The tree is the output; the lawyer picks."